**Briefing: What the Kepler Plugin Adds to Claude**

*What it is.* Kepler appears among the plugins in the Claude marketplace, at claude.com/marketplace/plugins/kepler. Its one-line description reads: "Connect your Kepler account for sourced financial analysis and model building." The plugin therefore works through a connection between Claude and the user's own Kepler account. The listing page carries an "Add to Claude" link.

*Its tools.* The plugin provides nine tools, which the listing presents by name in alphabetical order:

- `cancel_run`
- `continue_research`
- `continue_waiting`
- `get_run_result`
- `get_workbook_data`
- `is_run_done`
- `list_recent_runs`
- `lookup_company`
- `run_financial_research`

The listing gives the names only, with no parameters or descriptions for the individual tools. Two of the names begin with `continue_` and two begin with `get_`, while the remaining five each start with a different word.

*Its deliverable for models.* Model building is one of the two purposes in the plugin's description, and it has its own output format. When a user asks for a model, Kepler returns Excel workbooks that can be downloaded, in addition to figures that carry their sources. The listing illustrates this kind of request with the prompt "build a 3-statement model for NVDA."